"Why does your spreadsheet show a smaller number than the graph?" a client asks Hana, a freelance SEO consultant. She has a chart total, a downloaded file and rows pulled by a script, and none of them match.

Disagreeing counts are the stated trigger for gsc-api-completeness-reconciliation, a skill in the GSC (Search Console) Optimizer - Automations.app plugin on the Claude marketplace. The listing says it reconciles four views of Google Search Console data: chart totals, aggregate API requests, dimensional rows and CSV exports. It is described as doing so without confusing privacy omissions, row caps, aggregation or sampling, which are treated as separate matters. For Hana, that means a gap caused by a row cap should not be explained to her client as sampling or as a privacy omission. She adds the plugin to Claude and uses this skill to reconcile her figures.